One operator ran all ninety-six wells of a plate, and a research associate converting the results is about to copy that person's username onto every reading. The file also has a column for whoever reviews the run.

The field classification guide of the instrument-data-to-allotrope skill (Bio-Research plugin, anthropics/knowledge-work-plugins) says otherwise. In the Allotrope Simple Model (ASM), the operator name goes in the `analyst` field at the `<technique>-document` level, not in individual measurements. In the guide's hierarchy, `<technique>-document` holds per-run or per-sequence data, and `analyst` records who performed the analysis; the example value is "jsmith". For the reviewer, the guide names no standard ASM field and lists it as a custom or extension field, with "Pending" as its example value.